**Diagnosing a failed prefix check on thinking blocks**

Earlier turns succeeded, but the next Messages API request comes back with a 400 error from the prefix check on thinking blocks. If the conversation uses the MCP connector (the beta link to remote Model Context Protocol servers), look at whether a connected server changed its tools after the previous turn. Such a change can cause this failure when the server's tool list is unpinned, meaning it was not fixed through the beta pinning feature that `mcp-client-2026-09-15` and `mcp-client-2026-11-21` support.